Kenji is the technical founder of a small company whose support tool already runs on other models. His team has spent weeks adjusting prompts to make replies sound less robotic, and he wonders whether trying Claude could justify reopening a settled decision.

John Wang, a co-founder quoted on Anthropic's customer support solutions page, described reopening that same kind of decision. "Claude performed so well that we're reevaluating our entire model infrastructure," Wang said. He gave two reasons: "The reasoning capabilities are significantly better, and the conversational tone feels much more natural even out of the box." The second reason bears on Kenji's problem, since "out of the box" means before any special adjustment. Wang's words describe a reevaluation that was under way when he spoke, and they are his own assessment of how Claude performed for his company.